Claude Sonnet 5.5 at `medium` effort gives up real accuracy on long-horizon coding. On Anthropic's SWE-bench Pro subset it scored about 7 points lower than at its default, `high`, for about 59% of the cost per task, with 2 runs each. On an internal agentic-coding benchmark, with 1 attempt per task, it scored 62.7% at `medium` and 77.8% at `high`. Re-running failures at higher effort turns this tradeoff back into a saving, provided a failure signal such as tests exists.